**Spot the errors: a draft wiki entry on Enterprise Admin API keys**

An intern wrote this entry on issuing the key that programs use to manage a Claude Enterprise organization. It contains four mistakes.

> Any organization owner can make a key with whatever scopes a program needs. Open claude.ai, go to **Organization settings** > **API**, and find **Keys**. Click **Create key**, name the key, and select one or two scopes to begin with, since more can be added later. Click **Create**, which always finishes the job. Come back to the page whenever you need to see the secret.

**Error 1: who chooses scopes.** Only the primary owner has every scope available. An organization owner is limited to Compliance API scopes, and only on a key for their own organization.

**Error 2: starting small.** Scopes can't be added to an existing key, so the procedure begins with a full list of the scopes that the program needs. An omission shows up at run time: an endpoint that needs the missing scope returns `403 Forbidden`, with a message naming the scopes it accepts.

**Error 3: the last click.** When `delete:compliance_user_data` is one of the selected scopes, **Create** is followed by a further click on **Confirm and create key**.

**Error 4: the secret.** claude.ai displays the whole secret a single time. It starts with `sk-ant-api01-`, and it should be copied into a secrets manager before leaving the page.

The navigation in the draft is correct. The **Keys** section is on the API settings page at https://claude.ai/admin-settings/api-access, and **Create key** is followed by naming the key and selecting its scopes.